**Q: Claude drafts emails and sets alarms fine on my Android phone, but I can't get it to read my fitness data. What are the requirements?**

Health features in Claude on Android have stricter requirements than drafting emails or setting alarms, which are supported on all plans. Check each of these conditions:

- **Plan:** Pro, Max or Ultra only, where the features are in beta.
- **Android version:** Android 14 or later.
- **Health Connect:** This is required. It is Android's central platform for health and fitness data, and Claude reads your data through it.
- **Region:** The features are currently limited to users in the US.

All four have to be true for Claude to read your health data.